On Monday morning, a monitoring dashboard for a travel-booking chatbot shows an entry nobody on the team has seen before, pulled from the Claude Platform Compliance API Activity Feed. Its type is `anthropic_access`. The on-call developer wants to know what happened, why, and whether the entry can be trusted.

The event comes from Access Transparency, the feature that records views of an organization's data by Anthropic personnel. Its presence means that someone at Anthropic viewed the data. Fully automated safety monitoring doesn't produce this event, so it points to a person.

For the why, the developer looks up the event's reason in the Access Transparency reason codes, which describe the types of reasons Anthropic would access content. For trust, there is a separate check: Access Transparency events themselves can be verified with the transparency log.